Four jobs fall to the operator when a Helm install of Claude Platform MCP tunnels (research preview) goes ahead with no federation rule for the Tunnels API. The tunnel token has to be copied out of the Claude Console, a CA and server certificate have to be created, the CA has to be registered back in the Console, and the credentials have to reach the cluster in the form of Secrets. The toolset grows as well, adding `openssl` 1.1.1 or newer to `helm` and `kubectl`. This route is known as manual provisioning, or installing without programmatic access.